**Q: I've used Sorbet for years, so I ran `bundle exec srb tc` after editing an example in anthropic-sdk-ruby. It passed. That covers the CI type check, doesn't it?**

It doesn't. A bare `bundle exec srb tc` never looks at `examples/`, and the repository's CLAUDE.md says this is how "green locally, red in CI" has happened. Lint in Anthropic's Ruby SDK consists of rubocop, `steep check` for the RBS signatures, and Sorbet. The Sorbet step is:

```sh
srb typecheck --dir examples
```

That form type-checks the examples on top of the Sorbet signatures in `rbi/`. Use the `--dir examples` form after touching an example or any signature that the examples use.